One random value ties together the two nested requests of connector sign-up with Claude (beta). Your authorization server creates it when it saves Claude's authorization request, keeps its own `nonce` and code verifier under it, and sends it to `auth.claude.com` as `state`. Claude's `state`, like every other value in Claude's request, isn't copied over. So that the person returns to the right place, the redirect URI you send is the one pointing to your authorization server. The request built this way is called your sign-in request.